**How often does Anthropic test a customer-owned storage bucket, and will I hear about it?**

*If our bucket stops working for Claude Platform overnight, I'd rather not learn it by accident.*

Anthropic checks a bucket that you use as customer-owned storage daily, and organization webhooks can report the outcome. Two event types were added for this on November 23, 2026:

```
external_storage.failed
external_storage.recovered
```

The first is sent when the bucket fails the daily check. The second is sent when that bucket passes again. A typical handler opens an alert on the failure event and closes it on the recovery event. Because both events follow the daily check, they tell you about check results and not about the moment something broke. Organization webhooks were in beta when these events were added.